Every photo caption submitted to a birdwatching community site must be tagged as one of four habitats: forest, wetland, coast, or urban. The developer used to end each request with "Habitat:" as the opening of Claude's answer, so that a single word would follow.

That opening is a prefill, a partial assistant message for Claude to continue. Claude 4.6 and later models and Claude Mythos Preview do not support it on the last assistant turn, and the Claude API answers with a 400 error.

Classification tasks have two replacements. One is a tool with an enum field, meaning a field limited to a fixed list of values, that holds the valid labels: forest, wetland, coast, and urban. The other is structured outputs, the feature designed to make Claude's responses follow a given schema. With either one, the site drops "Habitat:" from the end of the request.